A video editor on the Max plan hit a limit on Tuesday and paid to keep going. Now he worries that paying pushed back the moment when his included allowance returns, and he isn't sure how many separate clocks are running.

Paying to continue means using usage credits, available on the Pro, Max, and Ultra plans, and they don't affect the reset timing of any limit. Most paid Claude plans include two limits: a session limit that resets every five hours and a weekly limit that resets once a week. Max and Ultra plans add a separate weekly limit for Fable, which also resets once a week. His Max plan therefore has three limits, all resetting as usual. Verified Ultra accounts are the exception on sessions: they have no five-hour limit.